**Q: A continue request is supposed to hold "only the new messages". What goes in `messages` when Claude's last response on my message thread ended in `pause_turn` and I have nothing new?**

An empty array. On a Messages API message thread (beta header `message-threads-2026-08-12` on every request), you resume a paused response by continuing from that response's `id`:

```json
"messages": [],
"thread": {"type": "continue", "previous_message_id": "<paused response id>"}
```

Don't add a new `user` message while the response is paused. Threads are best-effort, so the continue request may return a 404. In that case, replay the conversation: send your full copy in a new request with `"thread": {"type": "create"}`, and include the paused response in it.